**What belongs in the approval prompt, and can I print the URL as is?**

*My `confirm` callback for Claude's SDK browser toolset asks a teammate before uploads. I planned to drop the raw URL and arguments into the message.*

Show three things: the member (the browser action's name), the page's URL, and the call's input. Don't print the last two raw. Both can carry text that came from the page, so escape every character outside printable ASCII first. This applies to the beta browser toolset in both the Python and TypeScript SDKs.

Python:

```python
import json

def shown(value: object) -> str:
    return json.dumps(value, ensure_ascii=True, indent=2)
```

TypeScript serializes with `JSON.stringify`, then substitutes `\uXXXX` escapes:

```typescript
const shown = (value: unknown): string =>
  JSON.stringify(value, null, 2).replace(
    /[^\n\x20-\x7e]/g,
    (match) => `\\u${match.charCodeAt(0).toString(16).padStart(4, "0")}`
  );
```